**Backend operations for components in the email agent demo**

Component code on the backend of the Claude Agent SDK email agent demo would be able to do four things under an undated design proposal. It could get and set persistent UI state through `uiState`. It could start an action with `triggerAction(templateId, params)` and await a `Promise<ActionResult>`. It could write a log entry with `log(message, data?)`. It could also send a notification whose optional type is `'info'`, `'success'`, `'warning'` or `'error'`:

```typescript
notify: (message: string, type?: 'info' | 'success' | 'warning' | 'error') => void;
```

The TypeScript interface that groups these four members is `ComponentContext`.